Across 8 regional markets and in multiple regional languages, merchants on the Southeast Asian super-app Grab can get business recommendations at any hour. The recommendations are personalized, because they are drawn from data specific to each merchant. Anthropic's case study identifies the tool as Grab's Merchant AI Assistant and says that Claude supplies its conversational side and processes the merchant data.